Every Monday, Priyanka opens a Claude Code cloud session by hand and asks it to check her Python library for outdated dependencies. She'd like that to happen on a timetable, but she isn't sure an unattended run could still reach pypi.org.

Cloud scheduled tasks fit here. Their scheduled runs use the same cloud environments and the same network access levels as other cloud sessions. A cloud environment is the configuration that a session runs in: network access, environment variables, network secrets, and a setup script. In an environment with **Limited** access and **Allow package managers** checked, a scheduled run can reach pypi.org just as her Monday session does. Under **None** access, install commands can't reach package registries. Organizations with the unified HIPAA configuration have separately documented domains.

Cloud sessions require Pro, Max, Ultra, Team, or an Enterprise seat that includes Claude Code.